**I'm new to skills and curious how this works in practice. If I ask Claude for, say, a company newsletter, what does Anthropic's internal-comms skill actually tell it to do?**

The internal-comms skill, found in Anthropic's GitHub repository anthropics/skills, gives Claude the same three steps for any internal communication. First, Claude is to identify the communication type from the request. Second, it is to load the appropriate guideline file from the skill's `examples/` directory. Third, it is to follow the specific instructions in that file for formatting, tone and content gathering.

For your request, the type is a company-wide newsletter, so the file to load is `examples/company-newsletter.md`. That file's instructions then govern the newsletter's format, its tone and how its content is gathered.